While tidying startup code in a Windows language-lesson app, Oren moved the line that registers his event handler object below the line that enters the video session, thinking the order was cosmetic. It isn't. For the Zoom Video SDK on Windows, the troubleshooting guide in the Zoom plugin for Claude states that `sdk->addListener(delegate)` must be called before `joinSession()`. The delegate is the object whose methods, such as `onSessionJoin()`, receive the SDK's callbacks, and its registration is one of the five items the guide says to check when callbacks aren't firing. The guide's console example shows the order that Oren should restore:

```cpp
IZoomVideoSDK* sdk = CreateZoomVideoSDKObj();
sdk->initialize(params);
sdk->addListener(new MyDelegate());
sdk->joinSession(context);
```

A Windows message loop on the same thread still has to follow the join.